**Can I reuse my bucket's encryption key as the workspace's customer-managed key, and swap it later if needed?**

Plan on neither. Two keys are involved when you set up customer-owned storage for Enterprise Frontier Safeguards (beta) on Google Cloud Storage. One is the bucket's own encryption key. The other is a customer-managed key that you attach to the Claude workspace. These should be different keys, so pick a key for the workspace that isn't the one encrypting the bucket.

As for changing your mind, attaching a customer-managed key to a workspace is permanent. Confirm that you've chosen the right key, and that it is separate from the bucket's, before you attach it.